**Q: New to `/claude-api hillclimb`. How long does it keep going, and will it stop to ask me after each change?**

One choice settles both. Before the loop of changing your Claude app and re-running its eval starts, you pick among three modes:

- **Until plateau (recommended):** it keeps going until the target metric stops improving enough or a guardrail metric, one that must not get worse, regresses outside noise. Then it reports.
- **One round at a time:** it proposes, runs, reports and asks again. Pick this to steer each change.
- **N rounds:** you type a number, and it runs that many rounds, reports and asks whether to continue.

The mode is both the stopping condition and the check-in cadence. Between check-ins, the loop runs autonomously.